Searching the Anthropic Python SDK for a method that finishes a customer's approval, the developer of a museum audio-guide builder finds nothing. No SDK covers `auth.claude.com`, so the code exchange in Linked billing on Claude Platform (beta) is a plain HTTP POST to `https://auth.claude.com/v1/oauth/token`. The `httpx2` library comes with the Anthropic SDK and can send it.

The handler compares `state` using `secrets.compare_digest`, then checks `iss`, then looks for `error`, and only then posts the JSON body. Here `params` holds the callback's query parameters, while `state` and `code_verifier` are the values stored when the approval began.

```python
import os
import secrets
from pathlib import Path

import httpx2


def handle_callback(params: dict[str, str], state: str, code_verifier: str) -> dict:
    if not secrets.compare_digest(params.get("state", "").encode(), state.encode()):
        raise ValueError("state does not match")
    if params.get("iss") != "https://identity.anthropic.com/users":
        raise ValueError("iss does not match")
    if "error" in params:
        raise PermissionError(params["error"])

    assertion_file = Path(os.environ["CLIENT_ASSERTION_FILE"])

    response = httpx2.post(
        "https://auth.claude.com/v1/oauth/token",
        json={
            "grant_type": "authorization_code",
            "code": params["code"],
            "code_verifier": code_verifier,
            "redirect_uri": "https://app.example.com/claude/billing/callback",
            "client_id": "clid_01ABcDeFgHiJkLmNoPqRsTuV",
            "client_assertion_type": "urn:ietf:params:oauth:client-assertion-type:jwt-bearer",
            "client_assertion": assertion_file.read_text().strip(),
        },
        timeout=10,
    )
    if not response.is_success:
        raise RuntimeError(f"Exchange failed: {response.status_code} {response.text}")
    return response.json()
```

Endpoints and parameters can change during the beta.